How much searching did the agent do before writing, and how long is the file it produced? Diego, who runs a small travel-guide site, wants those two numbers without asking the agent to report on itself.

Claude Managed Agents (beta) puts tool calls on the session event stream as `agent.tool_use` events. Each has `ev.name`, such as `web_search`, `web_fetch` or `write`, and `ev.input`. For a `write` call, `ev.input["file_path"]` is the file written and `ev.input["content"]` is its content. With the Anthropic Python SDK, where `stream` comes from `client.beta.sessions.events.stream(session.id, betas=["managed-agents-2026-04-01"])`:

```python
n_search, last_len = 0, 0
for ev in stream:
    if ev.type == "agent.tool_use":
        if ev.name in ("web_search", "web_fetch"):
            n_search += 1
        if ev.name == "write" and ev.input["file_path"].endswith("brief.md"):
            last_len = len(ev.input["content"])
```

Diego swaps `brief.md` for his own filename. The length updates only on `write` calls; later `edit` calls are not counted.